**Q: Python MCP client wrapper: how do I fetch what tools the server offers?**

Call `list_tools()` on the client session, which is the MCP Python SDK's connection to the Model Context Protocol (MCP) server, and return the `tools` attribute of the result. In the custom client class from the Claude Academy course "Claude with Amazon Bedrock", where `self.session()` returns that session, the method looks like this:

```python
async def list_tools(self) -> list[types.Tool]:
    result = await self.session().list_tools()
    return result.tools
```

Note that the session's call is awaited and gives back a result object, so the list of `types.Tool` items comes from `result.tools`. Your application uses this method to get the available tools that it sends to Claude.